# Migration note: taking an agent definition from the Claude API to Amazon Bedrock

Permission policies for Claude Managed Agents are in beta on the Claude API, Amazon Bedrock, Claude Platform on AWS, and Claude Models on Google Cloud (Anthropic managed). The beta header is `managed-agents-2026-04-01`. Some behavior differs on Amazon Bedrock, and the difference that this note covers is what a toolset receives when a request names no policy.

**Before the move.** In the API, the `agent_toolset_20260401` toolset defaults to `always_allow`, so its calls run without a check. Custom tools have that same default. MCP toolsets, which carry the tools of an MCP server, default to `always_ask`, so each of their calls waits for your approval.

**After the move.** On Amazon Bedrock, an agent toolset or MCP toolset that a request sends with no permission policy gets `auto`. Where `auto` isn't available, it gets `always_ask`.

**What `auto` changes.** With `auto`, the server determines whether to allow a call, deny it, or ask you. That affects the two toolsets in opposite directions:

- Agent toolset calls that used to run unchecked can now be denied or held for approval.
- MCP calls that always waited for you can now run without approval.

**What to review.** Look for toolset entries that carry no `default_config.permission_policy`, since those are the ones whose behavior depends on the platform. `auto` is the policy to use for most tools, so the new default may suit them. For a toolset where a person must approve each call, choose `always_ask`. The statement that `auto` checks aren't billed applies to Anthropic-hosted Claude Managed Agents.